`otlpAuthMode` and `otlpHeadersHelper` are Claude Desktop settings for third-party (3P) deployments, added in v1.30096.1 (2026-08-13) as two ways to authenticate telemetry exports without static `otlpHeaders`. Setting `otlpAuthMode` to `inference-credential` reused the signed-in user's inference token. Pointing `otlpHeadersHelper` at an executable had that program print the collector headers as JSON.